An architecture firm's assistant converts floor-plan files with shell commands. The developer left the network wide open during setup, then realized that a single command could upload a plan to any server on the internet.

In Claude Managed Agents (beta), an open network lets data out: a `bash` command can post a file to an outside host. Two controls cover this risk. Limited networking restricts the hosts the environment can reach, which constrains `bash` running in the sandbox. The `web_fetch` domain list constrains the `web_fetch` tool, which runs on Anthropic's servers instead of in the sandbox.

The firm should set both. Even then the risk is lowered, not removed, because the agent can still put data it is allowed to read into its own reply or tool output.